**A user-message line addressed to the advisor**

The advisor-addressed line is the most effective placement Anthropic tested for shortening advice from the beta advisor tool (`advisor_20260301`, Claude Messages API). It goes in the user message, and an agent framework can prefix it once and keep it there:

```text
(Advisor: please keep your guidance under 80 words. I need a focused starting point, not a comprehensive plan.)
```

The advisor model receives the system prompt and user messages as quoted context about the executor's task, so direct instructions are followed much more reliably than third-person descriptions. The limit remains soft.